A TypeScript developer who wants to control spending on the Claude API usually faces one of two questions. If the same context is being sent again and again and paid for each time, the answer is prompt caching, set through `cache_control`. If the developer needs to know what a request's input will cost before sending it, the answer is token counting through `client.messages.countTokens`. These are the two cost optimization strategies for the Claude API TypeScript SDK.